`zoom_events_attendee_actions:read` and `zoom_events_attendee_actions:write` are Zoom Events classic OAuth scopes concerned with attendee actions performed by the host for an event or session. Each of these app permissions also has an `:admin` variant. In the partner-built Zoom plugin's classic scopes reference (`anthropics/knowledge-work-plugins`), the read scope covers List event attendee actions and List session attendee actions, while the write scope covers Update event attendee actions and Update session attendee actions.